`Betas = ["managed-agents-2026-04-01"]` is the request value that must accompany `ScopeID` when `client.Beta.Files.List` is called in the C# SDK. `ScopeID = session.ID` limits the list to the files of one Claude Managed Agents session (beta), and that filter depends on the beta value being written into the same request object:

```csharp
var files = await client.Beta.Files.List(new()
{
    ScopeID = session.ID,
    Betas = ["managed-agents-2026-04-01"],
});
```

Here `session` is the object returned by `client.Beta.Sessions.Create`.